To conclude that a plugin version has no release notes or description, a script calling the Plugins API cannot rely on seeing `null` during a key outage. In a Claude Enterprise organization, all plugins and versions in one response may have `null` for `release_notes`, `description`, `components`, `manifest_version`, and `display_name` even when values were declared, because the customer-managed encryption key that protects them is unavailable.